**Get RBAC Group (Claude API)**

Get RBAC Group is a Claude API endpoint that retrieves one RBAC Group, identified by its ID. RBAC stands for role-based access control. The call uses the HTTP method GET, and the group's ID replaces the `{rbac_group_id}` placeholder at the end of the path:

```
GET /v1/organizations/rbac_groups/{rbac_group_id}
```

The response is an `RBACGroup` object describing that single group. The endpoint belongs to the RBAC Groups API, which is offered to Claude Enterprise organizations only.